Two administrators compare screens. Lena, at a publishing house, opens the model menu in the settings and sees Claude models listed by name straight away. Farid, at a game studio on Amazon Bedrock Mantle, doesn't see that list.

Both use Claude Desktop on third-party (3P). In version 20.12914.0 or later, the **Choose a model** menu in the in-app configuration window lists Claude models by name before **Test model discovery** is run. There are three exceptions: Amazon Bedrock Mantle, AWS GovCloud Regions, and a single region of Google Cloud's Agent Platform. Farid falls under the first. Where the provider and credential kind support model discovery, clicking **Test model discovery** finds models to add from that menu.

Lena has a check of her own. If her gateway uses model names of its own, she should add the models that the test found instead of the pre-listed names.